Marcus maintains software for a small publishing house and has been asked to let Claude work with manuscript drafts. He assumes he must first write code to accept connections and pass messages to the right function, and he has blocked out a week for that plumbing.

He does not need to write it. Version 1 of the MCP Python SDK, the official Python library for Model Context Protocol servers, creates a server in one line after the import:

```python
from mcp.server.fastmcp import FastMCP

mcp = FastMCP("DocumentMCP", log_level="ERROR")
```

The resulting `mcp` object is a fully functional MCP server that handles tool definitions, client connections and message routing. Marcus can move straight on to writing the tools themselves. If he sets up his own project, he should install `"mcp[cli]<2"`, because version 2 renamed `FastMCP` to `MCPServer` and the import above fails on it.